**Q: I assumed Era Context's analysis tools for Claude only summarize past spending. Is there really nothing for forecasting?**

There is a forecasting tool, named `insights__forecast_spending`. It belongs to the insights group of Era Context, the personal finance plugin in the Claude marketplace, meaning the tools whose names begin with the prefix `insights`. That group has five members:

- `insights__analyze_spending`
- `insights__compare_spending_periods`
- `insights__forecast_spending`
- `insights__get_cash_flow`
- `insights__get_daily_financial_summary`

Going by their names, three of the five concern spending (analysis, comparison between periods and forecasting), one concerns cash flow, and one concerns a daily financial summary.